Getting the organization's entire usage back from a request that carried a project tag filter points to a specific mistake. In the Usage and Cost Analytics API on Claude Platform, where reports by project and project tag are in beta under the header `analytics-usage-cost-2026-08-24`, all usage is matched when two conditions meet: the filter's entry is empty, and the key it applies to does not exist in the organization. The thing to inspect is the tag key, which can be compared with the tag's name on the tags page in claude.ai.